**Subagent leaves `user_location` and `max_content_tokens` unset. Whose values apply?**

The calling agent's, if it has them. Claude Managed Agents (beta) resolves each of these two settings for a thread in a multiagent session by checking in order:

1. The thread's own tool configuration. A value set here wins over everything else.
2. The agent that called it.
3. The current configuration of the session's agent, meaning the agent that the session runs.

Suppose the session's agent sets `max_content_tokens`, the cap on page content that `web_fetch` puts in the context, to 20000, and a calling agent sets 8000. A thread with no value of its own gets 8000. If that thread set 30000 itself, it would use 30000, because these values are not merged. `user_location`, which localizes `web_search` results, follows the same order.